**Code review: a background script that calls `mcpdo`**

The script below drives an MCP (Model Context Protocol) server through `mcpdo`, the experimental connection client in `@modelcontextprotocol/inspector`. It runs as a background job, and the server has a `lookup` tool with a string property `zip` and an integer property `limit`.

```bash
mcpdo connect my-server
mcpdo tools/call lookup zip:=10001 --tool-arg limit=ten
```

**Comment 1: name the connection.** `mcpdo` falls back to the most recently used connection only on an interactive TTY. Here stdin is not a TTY, so the unqualified command is an error. The rule keeps a background job from acting on whichever server someone used last. Setting `MCP_ALLOW_DEFAULT_CONNECTION=1` would permit the fallback, but adding `@my-server` or `--connection my-server` (shorthand `--conn`) is explicit.

**Comment 2: use one argument style.** `tools/call` accepts `key:=value` positionals, `--tool-arg key=value` pairs, one inline JSON object, or `--tool-args-json`, and a call may use only one of them. This call mixes two.

**Comment 3: `ten` is not an integer.** Both `key:=value` and `--tool-arg` values are typed by the tool's input schema. A `number`, `integer`, `boolean`, `object` or `array` property is JSON-parsed, and a value that fails to parse to that type is a usage error naming the key. The `zip` argument is fine: the property is `"type": "string"`, so `zip:=10001` sends `"10001"`.

Revised:

```bash
mcpdo connect my-server
mcpdo @my-server tools/call lookup zip:=10001 limit:=10
```

An inline JSON object or `--tool-args-json` would instead be sent verbatim.